The `secret-config.md` file in the Claude for Manufacturing plugin was written to supply a missing mechanism. Before it existed, the rule that sensitive values go in secret storage appeared in three skills, `onboarding`, `quote-build` and `daily-production-report`, with nothing behind it. As a result a rate could never actually be stored. Because `quote-build` blocks any line that a missing rate feeds, every quote would have blocked on labor and burden.